**What happens if we run "Move everything" with Design systems switched off in Claude? Do we lose them?**

Nothing is deleted. While your organization's Design systems setting is off, design systems don't move from standalone Claude Design, though "Move everything" still moves projects and templates. No one can pick a design system for new decks, designs or chats, and no default applies. Existing design systems still open from their links, except with the HIPAA-ready configuration, where they don't open until the setting is back on.

After an Owner turns it on, go to the Artifacts page and click "Move what's left" in the banner, or choose it from the Claude Design menu.